Three developers at a farm-equipment marketplace each have a different Terraform release on their laptops, and an old ignore rule keeps every file beginning with `.terraform` out of Git. They are about to manage a listing-writer agent on Claude through Terraform and want one shared baseline.

Two changes fit the Anthropic Terraform provider (`anthropics/anthropic`, in beta). First, everyone should run Terraform 1.11 or later, since write-only secrets need that version. Any laptop or build machine on an earlier release gets upgraded before work starts. Second, `.terraform.lock.hcl` should be committed to the repository, which means narrowing the ignore rule so that it no longer matches the lock file.